Unlocking AI for high-stakes credit and compliance decisions depends on decision-grade connected intelligence from Moody's, in the view of the company's top executive. His reasoning was that trust becomes the standard as AI becomes the interface for decisions. The claim belongs to Rob Fauber, Moody's President and Chief Executive Officer, quoted in Anthropic's guide to Claude for the financial industry.